`claude purge` deletes the state that Claude Code holds for a single project. Give it the project's path, shown here with a placeholder:

```bash
claude purge ~/work/my-repo
```

The command removes four kinds of data:

* transcripts and auto memory under `~/.claude/projects/`
* per-session entries in `tasks/`, `debug/`, and `file-history/`
* the matching prompt lines in `history.jsonl`
* the project's entry in `~/.claude.json`, which covers trust, history, and MCP servers